**Someone I don't know sent me a link to a Claude Cowork live artifact. It's from inside my company, so it's fine to open, right?**

Don't treat that as enough. Live artifacts, made in Claude Cowork before August 19, 2026, are shared only within an organization, but you should still open shared artifacts only when they come from people you trust. Handle someone else's artifact the way you'd handle a file from an unknown sender. Note too that a shared live artifact uses the viewer's access: when you open it, it connects to your own connectors and data sources, not the sender's. If you don't trust the person who sent it, leave it unopened.